Spend limits are the cost control that admins have on a usage-based Claude Enterprise plan. They can be set at two levels: for the organization as a whole and for individual users. Since this kind of plan bills usage at API rates according to actual consumption, spend limits are how admins make costs predictable.